A developer about to write the first request for organization-wide engagement, adoption, or cost figures in Claude Enterprise needs to know which endpoints exist. Engagement and adoption here mean things like user activity, active-user summaries, and project, skill, and connector usage. Those endpoints belong to the Claude Enterprise Analytics API, and their reference is published at https://platform.claude.com/docs/en/api/beta/organization/analytics, under the path `api/beta/organization/analytics`. One gap to plan for: Claude Code activity that runs through Amazon Bedrock is not returned by this API.